At a logistics firm, every outgoing quote is supposed to go through the same review steps. The operations director had those steps built into a Claude Cowork plugin (a bundle of skills) and rolled it out, but several sales reps switched it off, and quotes are now being reviewed inconsistently.

The publishing option for this case is **Required**. When the owner of the organization's private marketplace, the admin-managed catalog of company-approved plugins, publishes a plugin as Required, it is installed and stays on. Users can't turn it off. The option is useful for things like compliance checks that everyone needs to run the same way, and a uniform quote review has that same shape. By contrast, a plugin published as Installed by default is installed for everyone but can be turned off. The director should ask the marketplace owner for the Required option.